**What does the Triple Whale plugin for Claude actually do?**

The Triple Whale plugin, which is listed in the Claude marketplace on claude.com, connects Claude to Triple Whale. Once the two are connected, you can analyze your real-time data and ask Claude questions about your business across every channel, phrased in plain language. The listing's tagline summarizes the purpose as "Analyze your real-time data across every channel." In practice, you type an ordinary question about your business into Claude, and the question can cover all of your channels at once.